Before searching for blocking patents, a triage needs to know what is being built, how it works, where it will be sold, which patents are already on the radar and how near launch is. Known patents might come from an engineer's remark, an NPE letter, a known SEP pool or a competitor's portfolio. Diagrams and specs supply detail, and the product description should give technical essence instead of marketing. These five topics are put to the user together, in one batch, at the intake step of `fto-triage`, the freedom-to-operate skill in Anthropic's claude-for-legal ip-legal plugin.